An `agent_with_overrides` object in Claude Managed Agents changes an agent's settings for one session. This Python SDK example, called through `client.beta`, overrides two fields:

```python
session = client.beta.sessions.create(
    agent={
        "type": "agent_with_overrides",
        "id": agent.id,
        "model": "claude-opus-5-6",
        "system": None,
    },
    environment_id=environment_id,
)
```

The `model` value replaces the agent's model with `claude-opus-5-6` for this session, and `"system": None` clears the system prompt. Since no `version` is given, the latest version of the agent is the base.